**The Message Batches API and prompt cache pre-warming**

The Claude Message Batches API rejects any request inside a batch that sets `max_tokens: 0`. On the Messages API, that value pre-warms the prompt cache: the prompt is read, the cache is written, and no output is generated. Two reasons explain why batches exclude it. Pre-warming aims at time-to-first-token, a measure that does not apply to batch processing. In addition, a cache entry written while a batch is being processed would likely expire before the follow-up request runs.